A developer whose MCP server, plugin, app, Skill folder, or other software appears in an Anthropic directory does not thereby become Anthropic's partner, employee, or agent. Nor does the listing bring permission to use the Anthropic name, its trademarks, or its intellectual property. This holds whether the software is included in one directory or several, and submitters acknowledge it under the Anthropic Software Directory Terms.